Two sisters run separate shops, one in Dublin and one in Boston, and they notice that their reports write the same day differently while the saved files are named alike. Both use Anthropic's Small Business plugin, whose currency and locale rule treats the two cases separately.

Dates in prose follow the owner's country convention. The rule gives "14 March" for most of the world and "March 14" for the US. The country comes from the `Country` field of the `## Business context` block. Dates in filenames do not vary by country and stay in the ISO form everywhere:

```
YYYY-MM-DD
```

The Dublin sister reads the day before the month in her summaries, and the Boston sister reads the month first. The filenames for both put the year first, then the month, then the day.